The author of a recipe-publishing app expected one API call to fix a garbled recipe file. The call came back with only a request to look at the file, and he couldn't tell how the exchange was supposed to continue.

Claude Platform's text editor tool works as a six-step exchange over the Messages API. First, the app sends the tool along with a user prompt. Second, Claude issues a `view` command in a `tool_use` block to examine a file or directory. Third, the app runs that command and returns the result in a `tool_result` block. Fourth, Claude might request an edit, such as `str_replace` to change text or `insert` to add text at a line number. Fifth, the app makes the edit and reports back. Sixth, Claude gives a complete explanation of what it found and what it changed.